**Q: Where does the Java file go in the Claude API quickstart, and how does Gradle know which class to launch?**

Create the project directory with its Java source folder in one command:

```bash
mkdir -p claude-quickstart/src/main/java && cd claude-quickstart
```

Next, add a build file, either `build.gradle.kts` for Gradle or `pom.xml` for Maven. The program that calls Claude through the Anthropic Java SDK is saved as `QuickStart.java` in the project's Java source directory, which is usually `src/main/java/`. Gradle learns the entry point from the `application` block of `build.gradle.kts`:

```kotlin
application {
    mainClass = "QuickStart"
}
```

The same build file applies the `application` plugin in its `plugins` block, and `gradle run` then starts the program. The setup needs JDK 25 or later.